Wanting a 5.6 model that reflects on tool results mid-loop leads to different answers within Microsoft Foundry. If the deployment is hosted on Azure, the Messages API lists Claude Sonnet 5.6 as Available and leaves Claude Opus 5.6 out. To get interleaved thinking from Claude Opus 5.6 on Foundry, the listed route is the other option, Microsoft Foundry (hosted on Anthropic).